The draft-response skill of Anthropic's customer-support plugin is invoked as a slash command followed by context about the customer's question, issue or request:

```
/draft-response <context about the customer question, issue, or request>
```

Its argument hint is `<situation description>`. One of the skill's own usage examples covers a feature request that is being declined:

```
/draft-response Responding to a feature request we won't be building
```

The text after the command describes what the reply to the customer needs to address.